"Did it save or not?" asks the on-call developer at a garden-seed catalog, after the connection dropped halfway through adding a greenhouse network to Claude's permitted addresses. For the Admin API's IP allowlist endpoint (beta), the answer depends on how the request ended.

A refused request saves nothing. After a timeout, an automatic retry or a 503, an earlier attempt might have been stored. The 503 means that the list couldn't be read or saved, or that the save couldn't be confirmed. The developer should wait a few seconds and read the list before trying again, here with the Python SDK, which sends the beta header:

```python
client = anthropic.Anthropic()

allowlist = client.beta.organization.ip_allowlist.retrieve()
print(f"ranges: {', '.join(allowlist.ip_ranges)}")
```

If the greenhouse range appears, the write went through. Repeating a write that was already saved changes nothing, provided that nothing else changed the list in between.